**`agent.message` and `agent.custom_tool_use` compared**

`agent.message` and `agent.custom_tool_use` are Claude Managed Agents stream events with different shapes. An `agent.message` holds a list of blocks in `event.content`, and the agent's words sit in `block.text` on blocks whose `type` is `"text"`. An `agent.custom_tool_use` exposes `event.name`, `event.input` and `evaluated_permission`, the last of which decides whether the client runs the tool. This Python SDK loop reads both:

```python
import json

for event in stream:
    if event.type == "agent.message":
        for block in event.content:
            if block.type == "text":
                print(block.text, end="", flush=True)
    elif event.type == "agent.custom_tool_use":
        print(f"\nCustom tool call: {event.name}")
        print(f"Input: {json.dumps(event.input)}")
```